Stating the software license of a Claude Code plugin takes one SPDX identifier, chosen from the full list published at https://spdx.org/licenses/. More than one license can be named with an expression like `"(MIT OR Apache-2.0)"`. In either case the value is a string, and the manifest reference in Anthropic's plugin-dev plugin places it in the `license` field of the plugin manifest, `plugin.json`.

```json
{
  "license": "MIT"
}
```